# The capability map in Anthropic's On-Call Kit

Anthropic's On-Call Kit (GitHub repository anthropics/oncall-kit) is a reference implementation, not maintained, that puts Claude in a team's incident channel. Its skills, the markdown instruction files that tell Claude how to do one job, never name a vendor. They refer instead to capabilities such as the metrics source or the pager. One file, `STACK.md`, binds each capability to the tool connection that the channel actually has, and no other file in the kit names vendors.

`STACK.md` is a generated file. `oncall-setup` produces it in Phase 0, called Discover, from the template `templates/STACK.md`, and the template says to regenerate it when connections change. The file opens with a header line:

```
Generated: {{date}} · Channel: {{#channel}} · Probed by: oncall-setup
```

Below the header sits a table with four columns: Capability, Bound to, Probe result and Notes. It has one row for each of eight capabilities:

1. `metrics`
2. `logs`
3. `pager`
4. `code`
5. `alert-channels`
6. `incidents`
7. `deploys`
8. `flags`

Several rows point at a tool connection; the template's placeholders suggest Datadog for `metrics`, Splunk for `logs`, PagerDuty for `pager` and GitHub for `code`. The `incidents` row answers a different question: where incident records are kept. By default they are threads in the on-call channel, and the alternatives are per-incident channels, pager incidents or tickets. The Notes cell of that row describes how a human opens an incident, for example by starting a "🔴 INC:" thread.